**Q: My tool takes nested inputs and I'd like to show Claude sample calls rather than explain everything in the description. I figured that needs some beta header?**

No beta is involved. Add `input_examples` to the tool definition. It is a plain field on the normal `tools` entry in the Claude API, so it needs no beta header and no beta namespace, and in Python you can keep calling `client.messages.create(...)`.

The examples show Claude how to call the tool: when to include optional parameters, which formats to use, and how to structure nested inputs. For your case, supply an example object with the nested structure filled in the way you expect it, and check it against the tool's `input_schema`. The field works on user-defined tools and Anthropic-defined client tools.